Seats and usage can be billed through AWS while a company still gets the complete enterprise version of Claude. On this path, as Anthropic describes it, the rollout includes single sign-on (SSO), admin controls, and native integrations, since what is delivered is the full product. Among Anthropic's four ways of running Claude on AWS, the one that works like this is Claude Enterprise in AWS Marketplace.